When Claude, working in Claude Code, asks the user for more context instead of spending tokens to figure something out, it is showing the tendency that Lydia Hallie's July 7, 2026 claude.com article links to lower effort. Reading more files, running tests and double-checking before coming back to the user is the tendency linked to the opposite end. The setting that moves Claude between these two patterns is the effort level.